How many tickets does it take to get a Claude workspace's safety data into your own AWS account? The engineer behind a solar-panel quoting assistant needs a number for sprint planning.

Customer-owned storage, part of Enterprise Frontier Safeguards (EFS, in beta), requires three things in AWS: a bucket, a KMS key, and IAM roles. A single CloudFormation or Terraform file creates all three, so that route is one deployment. With your own tooling, each is something you create yourself.

The order starts with step 1, updating your AWS organization's policies. It applies only if a resource control policy (RCP) denies AWS STS actions to principals outside the organization, and it's worth requesting early because another team often makes the change. Step 2 is creating the bucket and its KMS key.